**Claude Data dashboards shared without live sharing**

A Claude Data dashboard that is shared without live sharing loads its data through each viewer's own connections. Connections are the links a person has set up between Claude and a data warehouse, such as BigQuery or Snowflake, or another app, such as Salesforce. Live sharing is the beta feature that changes this, letting people in the organization see results from the sharer's connections instead. Claude Data is available on Pro, Max, Ultra, Team, and Enterprise plans.